**Experienced ClickHouse user here. My understanding is that the SQL Claude runs through the ClickHouse Claude Code plugin is read-only. Correct?**

That's right. The ClickHouse plugin for Claude Code lets you run read-only SQL queries against the data in your ClickHouse Cloud databases. The plugin's listing in the Claude plugin marketplace words it this way: "Run read-only SQL queries against your data and get instant analytical answers." The word "instant" is the listing's own description of how quickly those answers come back. As with the plugin's other features, you request the queries through natural conversation with Claude.